**Q: Endpoints for reading, editing and removing one memory in the Amazon Bedrock Memory Stores API?**

All three share one path, which names both the memory store and the memory inside it. In this beta API, part of Claude Managed Agents for Amazon Bedrock, the HTTP method decides what happens to the memory:

```
GET    /anthropic/v1/memory_stores/{memory_store_id}/memories/{memory_id}
POST   /anthropic/v1/memory_stores/{memory_store_id}/memories/{memory_id}
DELETE /anthropic/v1/memory_stores/{memory_store_id}/memories/{memory_id}
```

GET retrieves the memory, POST updates it and DELETE deletes it. Updating is a POST that includes `{memory_id}`; a POST to `/anthropic/v1/memory_stores/{memory_store_id}/memories` without that final segment creates a new memory instead.